Priya, a backend developer, had just started her workstation and wanted to get back into a long-running Claude Code conversation from her shell. The command failed with `job not found` on one try and `still starting` on the next, so she wrapped it in a retry loop.

The command was `claude attach`, which opens the full conversation of a background session, a Claude Code session that keeps running without a terminal attached. Claude Code v2.1.210 changed it to wait while the background service is starting or reconnecting instead of failing with those errors, which made her loop unnecessary:

```bash
claude attach <id>
```

That release also began reporting a session that finished during the attach as exited, and a terminal resize made during a slow attach was applied once the attach completed. Background sessions are managed through agent view, which is in research preview.